Picture a job that submits a list holding its own range and forgetting the office's. Claude accepts that as far as lockout checks go, and the office range is removed. Worse, if the dropped range is over the allowlist limits, it can't be added back. The only safeguard that the beta IP allowlist Admin API applies is confirming that the sender's own address stays on the list, and even that runs only when the allowlist is on.